**Field guide: identifying a prompt change from its cache reads and writes**

Every Claude Messages API response has `usage` fields, which Anthropic used to count prompt tokens read from and written to the prompt cache. Its October 20, 2026 test offers reference patterns. The setup was a conversation of about 101,000 tokens, 20,000 of them system prompt, with no tools, adaptive thinking, the 5-minute cache, a breakpoint on the system prompt, and automatic caching. The models were Claude Fable 5.1, Claude Opus 5.5, Claude Sonnet 5.5, and Claude Haiku 5.5, and two conversations per model agreed.

| Pattern | Change that produced it |
| --- | --- |
| All 101,000 read, none written | No change, or an effort change set per message |
| All read, only new text written | A 25-token mid-conversation system message, or a 25-token status line ending the newest user turn |
| 20,000 read, 81,000 written | An effort change at the top level of the request |
| None read, all 101,000 written | 25 tokens added to the front or end of the system prompt |

The direction of a top-level effort change made no difference to the third pattern. Claude Fable 5.1 and Claude Sonnet 5.5 moved to `low`, Claude Opus 5.5 and Claude Haiku 5.5 moved to `high`, and all kept only the system prompt cached.

Look next at the following request, because it separates a one-time rewrite from a repeating one. After a top-level effort change, a mid-conversation system message, or 25 tokens appended to the system prompt, the next request read the new prefix. A fresh status line at the front of the system prompt wrote the entire prompt again, so consecutive requests with zero reads are a reason to check for text there that changes each time.